`web_fetch` and `web_search` are the two web tools of the `agent_toolset_20260401` toolset in Claude Managed Agents (beta `managed-agents-2026-04-01`). Each is switched through its own entry in `configs`, made of a `name` and an `enabled` value. They should be on only when the job as described needs the web; for general-purpose or open-ended jobs they stay off.

```json
"configs": [
  { "name": "web_fetch", "enabled": false },
  { "name": "web_search", "enabled": false }
]
```